A developer working on a gym membership app wrote a small tool service for class schedules. It serves plain HTTP on another machine, and she wonders whether she can paste its `http://` address into her agent and skip the certificate work.

Self-hosted Claude Managed Agents doesn't permit that for a remote machine. Her service is a Model Context Protocol (MCP) server, which gives agents tools for another system, and its URL is added to the agent with the MCP connector. That URL must use HTTPS. The one exception is a host that is a loopback address.

Since the schedule service runs on a separate machine, she serves it over HTTPS, lists its exact hostname in `mcp.allowed_hostnames` in the settings file, applies the change, and then gives the agent the `https://` URL.